**What the remote engine does while the app is away or awaiting an answer**

A disconnect of the desktop app does not necessarily stop work on the remote machine, because the Claude Code engine on the SSH host is able to continue running without it. Approvals, however, come from the user: the request is shown in the app, and the engine holds on the host until a response arrives. This is how permission prompts and disconnects behave in SSH remote sessions of Claude Desktop on third-party (3P), available in version 1.40609.0 or later.